Five levels was the depth limit set when Claude Code first allowed sub-agents to spawn further sub-agents. Under that change, an agent launched within a session could launch its own sub-agents, and those could do the same, as long as the chain stayed within 5 levels. The capability shipped in version 2.1.172 of Claude Code.